An MCP server that is reachable only over IPv6 can't be served through an MCP tunnel in Claude Enterprise. Before deploying, confirm that each server you plan to expose accepts IPv4 connections from the place where the tunnel stack runs. The constraint comes from the stack's proxy, the component that connects to MCP servers: its IP version limit is IPv4 only.